**Q: Aura plugin on the Claude marketplace: how many tools, and what are they called?**

Six. Aura is the company intelligence and workforce analytics plugin listed at claude.com/marketplace/plugins/aura, and its listing names these tools:

- `find_companies`
- `get_company_subsidiaries`
- `get_monthly_headcount`
- `analyze_employee_growth`
- `breakdown_by_job_function`
- `analyze_seniority_levels`

Going by their names, the first two concern companies and their subsidiaries, while the other four concern a workforce: monthly headcount, employee growth, job functions and seniority levels. The same listing says that Aura enables users to search company databases, analyze employee headcount trends, track hiring and attrition rates, explore corporate structures, and benchmark workforce metrics across industries.